Getting the full 1M window in Claude Code cloud sessions depends on how widely you want it to apply. If it should hold for every model in a cloud environment, put `CLAUDE_CODE_AUTO_COMPACT_WINDOW=1000000` in that environment's variables. If it should hold for future sessions on a single repository, commit a `modelSettings` entry such as `"claude-opus-5-5": { "autoCompactWindow": 1000000 }` to `.claude/settings.json`. From within a running cloud session, use `/autocompact 1M`. Threads in a project are an exception and retain their own window.